**I assumed that switching a Claude Managed Agents custom tool to `auto` is purely a configuration edit, with nothing to touch on the machine that runs the tool. Right?**

No, there is a step on that machine first. Before you set `auto` on a custom tool, upgrade the SDK that serves the tool. The same rule holds for `always_ask`. A custom tool is one you add beyond the built-in toolset, and in a self-hosted environment the SDK serving it is the one in your worker, where tools built on `AgentToolContext` are handed to `tool_runner()`. So the order of your rollout is: upgrade that SDK, deploy the worker, and only then change the tool's setting to `auto` or `always_ask`.